The Data retention page of a workspace in the Claude Console is where you take that workspace off a customer-owned bucket in Enterprise Frontier Safeguards (EFS, in beta). One option is selecting another bucket under **Sealed Safety Data storage**, which calls for a conversation with your Anthropic account team first. The alternatives are the **Anthropic managed** card or, if it is listed, the **Legacy ZDR** card (Legacy Zero Data Retention). Check **Safety Case and Transcript storage** as well, change it if it still shows the bucket, and then save.